Good news arrived too easily at a shipyard: a saved query showed Claude chat and Cowork costs falling week after week, while overall spending stayed level. The developer was asked to confirm the savings.

Nothing was saved. Employees had started using Chat and Cowork unified, which brings Cowork's features into claude.ai chat. In the Claude Enterprise Analytics API, that moves a user's usage out of the chat and Cowork figures, while days before the user started stay under chat or Cowork. Total token usage, total cost, and overall active user counts do not change. A cost or usage report filtered by product leaves the unified usage out unless `products[]` includes `chat_cowork_unified`:

```
products[]=chat&products[]=cowork&products[]=chat_cowork_unified
```

After changing the filter, restart pagination without a cursor, since an old cursor returns a 400 error. These report endpoints are legacy and remain supported; new integrations should use the Usage and Cost Analytics API.